**rbac_roles only returns 20 items. Cap?**

Calling `GET /v1/organizations/rbac_roles` on our Claude Enterprise org. I get 20 roles back. Is that a hard maximum?

**Answer:** No, 20 is just the default page size. The Claude API's List RBAC Roles endpoint (beta organization API, Claude Enterprise organizations only) takes an optional `limit` query parameter that sets the number of items per page. It accepts values from 1 to 1000, and leaving it out gives you 20. This request asks for the largest allowed page:

```bash
curl "https://api.anthropic.com/v1/organizations/rbac_roles?limit=1000" \
    -H 'anthropic-version: 2026-10-21' \
    -H "Authorization: Bearer $ANTHROPIC_API_KEY"
```